**Quick check: does zero data retention eligibility extend to progress updates, or is there fine print?**

Both are true. Claude's progress updates feature is eligible for zero data retention (ZDR), and the qualification is that restrictions apply to Covered Models. State the two together whenever you describe the feature's ZDR status.

Progress updates are the short notes that Claude writes between tool calls for whoever is watching an agent. On Claude Platform they are in beta on select models, including Claude Fable 5.2 and Claude Opus 5.6. You show them through the Messages API by setting `thinking.display` to `"updates"` and sending the `thinking-display-updates-2026-08-18` beta with each request.